Every principal in Anthropic's AWS account gets exempted, across all actions and resources of the statement, by one extra line beside the organization ID. In the example `Deny` statement on `["sts:*", "s3:*", "kms:*"]`, with `"Principal": "*"` and `"Resource": "*"`, the condition reads:

```json
"Condition": {
  "StringNotEqualsIfExists": {
    "aws:PrincipalOrgID": "o-exampleorgid",
    "aws:PrincipalAccount": "804820989669"
  },
  "BoolIfExists": { "aws:PrincipalIsAWSService": "false" }
}
```

If accounts are already listed under that key, the ID joins the existing list instead of forming a duplicate entry. That line, `aws:PrincipalAccount`, is the resource control policy exception for customer-owned storage on Amazon S3 in the Enterprise Frontier Safeguards beta.